A `subject_prefix` that holds an Azure managed identity's whole 36-character object ID does the same job in an Anthropic federation rule as an exact `claims.oid` match. The **Connect workload** wizard in the Claude Console fills in both when it configures Workload Identity Federation for Microsoft Entra ID. The equivalence depends on the complete value. Never enter a wildcard or a partial GUID, because such a rule authorizes every managed identity and service principal in the tenant to exchange tokens for Claude API access.